**`/v1/oauth/revoke` with `connection_id` is repeatable**

`https://auth.claude.com/v1/oauth/revoke`, called with a `connection_id`, can safely be sent more than once for a Linked billing customer (Claude Platform OAuth, beta). Its response carries `revoked_connection_ids`, the connections ended by that particular call. The list is empty when the call found nothing to end, which usually means the connection was already over or the ID was unknown. Those two causes look identical in the response, so check whether the customer is linked to confirm the result.